While testing, Omar stops his meeting bot dozens of times a day from the terminal. He wants pressing Ctrl+C to run the shutdown code instead of cutting the program off.

The example bot for the Zoom Video SDK on Linux, in the Zoom plugin's "Session Join Pattern" guide, registers a single handler for both `SIGINT` and `SIGTERM`. The handler marks the delegate (the object that receives SDK events) as stopped and quits the GLib main loop. `g_main_loop_run` then returns, and the program continues into its normal cleanup.

```cpp
void signalHandler(int signum) {
    printf("\nReceived signal %d, cleaning up...\n", signum);
    if (delegate) {
        delegate->stop();
    }
    if (g_loop) {
        g_main_loop_quit(g_loop);
    }
}

signal(SIGINT, signalHandler);
signal(SIGTERM, signalHandler);
```

The two `signal` calls go in `main`, before the SDK object is created.